**Pairing session transcript: writing a reconnect for Claude Managed Agents in TypeScript**

*Junior:* Our laptop client drops Wi-Fi a lot. I call `events.stream()` again when that happens. Is that enough?

*Senior:* No. The session stream uses SSE, server-sent events, and SSE can't replay. Your second stream begins at the moment you open it. Whatever the agent emitted while you were offline is missing, and you get no error about it.

*Junior:* So where do the missing events come from?

*Senior:* From `events.list()`, which gives you the full history. Read that before you consume the live stream, and keep a set of event IDs so the overlap isn't handled twice.

*Junior:* List first, then open the stream?

*Senior:* Open first, list second, tail third. Once the `stream()` call has been awaited, the stream is open and buffering server-side while you work through the history:

```ts
const seenEventIds = new Set<string>()
const stream = await client.beta.sessions.events.stream(session.id)

for await (const event of client.beta.sessions.events.list(session.id)) {
  if (!event.processed_at) continue
  seenEventIds.add(event.id)
  handle(event)
}
// tail `stream` here, handling only IDs that are not in seenEventIds
```

*Junior:* What's the `processed_at` line for?

*Senior:* Every event on the stream has that field. It's an ISO 8601 time, set when the event finishes processing. Things we send, like `user.message` and `user.interrupt`, have `null` there while they wait behind earlier events.

*Junior:* And we skip those in the history?

*Senior:* Right, and note that we skip them before adding the ID. They're still queued, and the stream sends them once they're processed. If the ID were already in the set, the dedupe would throw that delivery away.